For a trainee in a metabolism lab who cares about GLP-1 (glucagon-like peptide-1), the suggested move is to hold GLP-1 delivery fixed and stay open about the solution instead of insisting on an engineered T cell. T cells are described as not designed for protein secretion, while B cells secrete protein better; peptide engineering for extended half-life, oral peptides and small molecules are also named as better options. This advice appears in the GLP-1 case study of the Parameter Fixation Strategy, in the scientific-problem-selection skill of Anthropic's Bio-Research plugin.